A former nurse starting law school at forty has never written notes on a judicial opinion. Being quizzed from the first minute discourages him, and he would rather be shown what good work looks like.

Explain-to-me mode in the case-brief skill of the law-student plugin (anthropics/claude-for-legal) suits that preference. It uses the same scaffolded workflow as the stricter drill-me mode, with a softer tone. The skill walks him through each section of the brief and offers structural prompts, for example "a good holding is one sentence, yes/no + the rule". It still waits for him to write the content. The skill states the limit directly: explain-to-me does not mean "write the brief for me." It means "explain what a good brief looks like, and guide me through writing mine."